A tester updated the database of the email-agent demo from the anthropics/claude-agent-sdk-demos repository, opened the email table, and found the new column empty for every row. He suspected that the update had failed and drafted a bug report.

What he saw is the expected result of the `add-imap-uid.sql` migration. This SQL file adds an `imap_uid` column to the `emails` table to hold IMAP server UIDs, the identifiers of messages on the mail server. Emails that were already in `database/emails.db` when the migration ran have `NULL` for `imap_uid`. New emails synced after the migration have their UIDs populated. To judge whether things work, he should look at messages synced after the change: those rows carry a UID, whereas a `NULL` on an older email is normal.